Designing the log table for a car-wash chain's booking bot, a developer has columns for timestamp and reply text and wonders what else is worth storing from each Azure call.

The body is familiar: Claude in Microsoft Foundry returns the standard Claude API response format, `usage` object included. The extra value is in the HTTP response headers, which carry two identifiers for debugging and tracing:

- `request-id`
- `apim-request-id`, where APIM stands for Azure API Management

Both deserve a column. When contacting support about a call, the developer should provide the two values together, because the pair helps teams locate and investigate the request across Anthropic's systems and Azure's. Anthropic also recommends logging activity on at least a 30-day rolling basis, so IDs for recent calls will be on hand.